**I clicked reject when Claude Code asked about an MCP server from our project, and now my local settings file has a new key I never typed. Did Claude Code do that?**

Yes, that's the expected result. When you turn down a server from a project's `.mcp.json` file in the approval dialog, Claude Code records the decision by writing `disabledMcpjsonServers` to `.claude/settings.local.json`. The key holds an array of server names as they appear in `.mcp.json`, so rejecting a server called `filesystem` corresponds to this:

```json
{
  "disabledMcpjsonServers": ["filesystem"]
}
```

From then on the server's status shows as rejected. Sessions that load that settings file skip the listed server without asking you about it again.